Not every tool that Claude gets for Atlassian work carries the name of a single app. Three share the prefix "execute": `executeRead`, `executeWrite` and `executeDestructive`. Three others are `discover`, `atlassianUserInfo` and `getAccessibleAtlassianResources`. Together these six general tools sit beside the app-specific Jira, Confluence, Loom and Teamwork Graph tools in the Claude marketplace listing for the Atlassian connector.